A freelance web developer is adding his first custom rows to Claude Code's `/model` menu and wants to write as little as possible. He needs to know what is mandatory and what happens to the parts he skips.

The `modelPicker` setting (Claude Code v2.1.242 or later, read from user settings, managed settings or `--settings`) is an object with an `options` array and an optional `replaceBuiltInOptions` Boolean. Each row in `options` requires only `model`; `label`, `description` and `behavesAs` are optional.

```json
{
  "modelPicker": {
    "options": [
      { "model": "us.anthropic.claude-opus-4-8" },
      {
        "model": "us.anthropic.claude-sonnet-4-6",
        "label": "Sonnet (production)",
        "description": "Day-to-day work"
      }
    ]
  }
}
```

Without a `label`, Claude Code titles the row with the built-in name for a model it knows, or with the model ID otherwise. Without a `description`, it writes a generic second line. The `behavesAs` field needs v2.1.257 or later.